Jun's nightly script reads plugins across the subsidiaries of a Claude Enterprise parent organization. Some rows fail with a 400 and others with a 404, and his code logs both as "lookup failed."

On Get Plugin (`GET /v1/organizations/plugins/{plugin_id}`) in the Claude API's Plugins API, those codes separate two problems with the `organization_id` query parameter, which names the child organization to read. A value that is neither an organization UUID nor an `org_`-prefixed ID returns a 400, as would happen if a subsidiary's plain name slipped in from a spreadsheet. A 404 is returned when the organization is not a child of the key's parent, or when the Plugins API is not available in that organization.

For a malformed value, Jun corrects the format. For a 404, he checks whether the organization is a child of the key's parent and whether it has Plugins API access, which organizations with HIPAA readiness enabled lack.